The resource pattern `arn:aws:aws-external-anthropic:*:*:workspace/*` matches workspaces on Claude Platform on AWS by using wildcards. It goes in the `Resource` field of an ordinary AWS IAM statement. IAM handles access control for the platform, so standard policy syntax grants or denies particular API actions on particular workspaces. This statement allows two actions on every workspace the pattern matches:

```json
{
  "Effect": "Allow",
  "Action": [
    "aws-external-anthropic:CreateInference",
    "aws-external-anthropic:CountTokens"
  ],
  "Resource": "arn:aws:aws-external-anthropic:*:*:workspace/*"
}
```